Renaming a document in a Claude Managed Agents (beta) memory store and rewriting its text are handled by one operation. Supplying a new `path` renames the memory, supplying new `content` changes the text, and a single request may carry both. The caller needs the memory's `mem_...` ID, since paths are how create places a memory while IDs are how update finds one. The operation is UpdateMemory, at `POST /v1/memory_stores/{memory_store_id}/memories/{memory_id}`.